**My manager wants two lines on Claude Sonnet 5.6. What is it for, and what's the catch?**

*I haven't followed the releases closely.*

Claude Sonnet 5.6 (`claude-sonnet-5-6`) offers the best combination of speed and intelligence for well-scoped coding, agent, and enterprise workloads.

The change to flag is the default effort level, which drops to `medium` from `high` on Claude Sonnet 5.5. Requests that never set effort will run at a different level after the switch, and the API won't return an error about it. Set `high` explicitly to stay there. A level doesn't mean the same amount of thinking on each model, so test several on your own tasks. Code written for Claude Sonnet 5.5 can also hit breaking changes; for example, thinking can't be disabled.